An actor, in Claude's Usage and Cost Analytics API (beta), is the identity a request is attributed to. Grouping by `actor` returns an object on each row whose `type` gives the kind: user, service account, federated cloud identity (an AWS or Google Cloud principal, for organizations accessing Claude through their cloud platform), or the API key when none of those is behind the request. Unattributable usage has `actor: null`. In the Python SDK:

```python
import anthropic

client = anthropic.Anthropic()

rows = client.beta.organization.analytics.usage.list(
    starting_at="2026-09-01T00:00:00Z",
    ending_at="2026-09-08T00:00:00Z",
    group_by=["actor"],
)

for row in rows:
    print(row.group.actor, row.usage.total_tokens)
```